**Validating organization identifiers in a shared parser**

A validator that requires an `org_` prefix suits most other Anthropic APIs, and within the Claude Compliance API it suits Activity Feed, chat, and project records. It would reject the Effective organization settings response, though, where a field of the same name holds a bare UUID. Chat and project code should read `organization_uuid` anyway, because the prefixed field is deprecated on those records. The field with this split format is `organization_id`.